**How to Set Up a Recurring Quarterly Portfolio Review with Claude**

These steps turn Claude Academy's portfolio performance review workflow into a routine that you can run each quarter.

1. **Check data access.** The workflow retrieves data from FactSet and assumes that the integration is already enabled. A provider's data may need its own subscription or API key from that provider.

2. **Prepare a project.** Create a project in Claude for the analysis, and upload reference documents such as previous analyses or style guides.

3. **Begin with a small dataset.** Claude Academy advises testing a workflow on smaller datasets before scaling it to a full analysis. A handful of holdings makes a suitable first run.

4. **Retrieve.** Name the provider and the tickers at the start of the prompt, then list the performance and fundamental data you want for each holding. The example opens this way:

```
Using FactSet, retrieve the following for my technology holdings (MSFT, AAPL)
```

5. **Analyze.** Ask Claude for portfolio-level and position-level analysis of the retrieved data.

6. **Create.** Request the review dashboard with a prompt that starts "Create an interactive artifact", followed by the views it should show.

7. **Scale up.** After the small test works, run the sequence on all of your holdings. The approach extends to any holdings for which data is available.

8. **Keep what worked.** Save the successful prompt sequence as a template, which is the practice Claude Academy recommends for recurring analyses. Next quarter's review can then start from the saved Retrieve, Analyze and Create prompts.